**Seasonal wording for one session only**

A ski-resort help desk has a Claude Managed Agents agent and a text file of holiday-week instructions. To try them on a single session, a developer writes a heredoc for `ant beta:sessions create` in the Anthropic CLI, nesting `system: "@./prompt.txt"` under `agent`. The session receives that path as literal text.

Normally `ant` swaps a string starting with `@` for the named file's contents. A stdin body cannot do so for some nullable strings inside an object, and `agent.system` on this command is one of them. Moving the whole agent object to the structured flag makes the file load:

```sh
--agent '{type: agent_with_overrides, id: agent_01..., system: "@./prompt.txt"}'
```

Replace `agent_01...` with the real agent ID. Remove `agent` from the stdin body as well, because when an object is set in both places, which side wins can depend on the `ant` version.